A client may call the Security posture endpoint of the Claude Platform Compliance API and be told that a header is required. The status is 400, the type is `invalid_request_error`, and the full text is `anthropic-version: header is required`. Only some Compliance API endpoints send this message when the header is absent, and Security posture is one example. The missing piece is the `anthropic-version` header, which belongs on all Compliance API requests with an available API version as its value.